**What to time after adding prefetch**

*Experienced asker:* I prefetch predictable tool results into the first user turn of my Claude API agent. The median run got faster. Ship it?

*Answer:* The typical wait is only one of the measurements. Time the slow tail as well, meaning the slowest runs. Then consider whether a person is watching the screen. With the results already in the first turn, the first call may think before it outputs anything, so check time to first visible output too if anyone waits on it. Keep in mind that the prefetched results also add input tokens to the calls that remain.